**I've built a lot of SDK integrations, so quick architecture check on Zoom Cobrowse: only the support side needs a token, and the customer just loads the script anonymously?**

That is mistaken. The Zoom Cobrowse SDK defines two distinct roles, customer and agent, and each of them requires a JWT. What differs between them is the integration method. The customer side goes into your website through CDN or npm, while the agent side uses an iframe (CDN) or, in BYOP (Bring Your Own PIN) mode only, npm. The JWT authentication pattern is the same for both. The zoom-cobrowse-sdk skill in the Zoom plugin from Anthropic's knowledge-work-plugins repository calls this its key insight about the two roles.